"Can we renew with these people on the same terms?" A sales director types the question into a chat channel, and a procurement manager emails something similar a day later. The in-house lawyer who picks up each message usually spends the first hour working out who the company is and what was agreed before.

Sandstone, a system for legal departments, addresses that first hour. Its listing on the Claude marketplace says that when a request comes in from Slack, Teams, email or anywhere else the business works, the legal team "starts with full context instead of from scratch." The basis for the claim is how Sandstone describes its design: every request, document, company and person tied to legal work is connected in one system. The Sandstone connector brings that same context to Claude.